The Energy Aspects connector for Claude draws on three content types from the energy research firm Energy Aspects. First are in-depth research publications, which contain analysis and forecasts. Second are EA Live posts, which carry intraday market commentary written by analysts. Third is a library of quantitative timeseries.